**Worked example: three text cards become an MP4 with MegaScenes' Video Generator**

Suppose a person has added Video Generator, the MegaScenes plugin from the Claude marketplace, and wants a short animated announcement for a book club. They give Claude three cards in order, each with a title and a supporting sentence, and ask for a finished MP4:

1. "Spring Reading List": "Four novels are on the schedule this season."
2. "First Meeting": "We start with the shortest book."
3. "Join Us": "New members are welcome at any session."

The plugin includes two components. One is named "Video Generator Megascenesapp", and it connects to megascenes.com. The other is named "motion-title-cards", and this request matches the situation it is written for: a person who wants animated text cards as a finished MP4.

The motion-title-cards component gives Claude two instructions. The first is to render, with MegaScenes, the titles and supporting sentences that the person supplied, which here means the three book club cards. The second is to give the person the file link.

MegaScenes describes the plugin as a motion card studio, and its description says what the result should be. The ordered text cards become an MP4 with animated titles, accent shapes and transitions, and the video is saved in the person's MegaScenes library.